**Sending an instruction and following it to completion**

To tell an agent "Deploy main to staging." and wait for the outcome, a Python client of a Claude Managed Agents session with async tools does three things in order. It records the IDs of all past `session.status_idle` events as already seen. It posts the text as a `user.message` event:

```python
message = {"type": "user.message", "content": [{"type": "text", "text": text}]}
client.beta.sessions.events.send(session.id, events=[message])
```

Finally it consumes the session's stream until the turn ends. The reference client wraps this sequence in `run_turn(text)`. Overlapping calls to it aren't intended, and neither is pointing it at a session that another process created.